**Reaching a hosted tool server and a local one**

A developer is building a project management assistant. The ticket vendor hosts a remote MCP server, which offers tools that Claude can call. He has begun writing an MCP client only to relay those calls, along with code that reshapes data for the Claude API.

For the vendor's server, the MCP connector on Claude Platform removes that work. It connects Claude to remote MCP servers so Claude can call their tools, and you do not run your own MCP client.

His second server runs locally on his laptop. Local servers, prompts and resources are examples of cases where you run your own MCP client. There, the client-side MCP helpers apply. They are SDK helpers that convert between MCP types and Claude API types, replacing his hand-written reshaping code.